**Q: Why does the outreach-composer skill split my contacts into verified and inferred when it asks for approval?**

The split is a standing rule. The outreach-composer skill in Anthropic's Small Business plugin tells Claude: "Always separate verified from inferred in the approval." Inferred contacts are the ones whose addresses have not been verified. In the skill's sample batch, where 3 of 12 contacts are inferred, the closing question is:

```
Approve all 12, approve the 9 verified only, or make changes?
```

The skill gives two reasons. Separating the groups offers the owner a real choice instead of an all-or-nothing one. It also surfaces the domain-reputation risk of mailing unverified addresses, which the skill says the owner cannot be expected to know about.